# Worked example: a distractor no student would pick

Gate B, the second verification check in Anthropic's `k12-check-for-understanding` skill (repository `anthropics/k12-teacher-skills`), asks whether the error behind each distractor really produces that distractor. A distractor is a wrong choice written to reveal a particular error. If no described reasoning reaches it, it is unpickable, and the student it was written for lands on some other choice where the teacher's interpretation guide has no row waiting.

**The item.** A table shows totals of 45, 70, 95 and 120. One distractor reads "the total paid does not increase by the same amount every time."

**Step one: compute the numbers as written.** The skill suggests a few lines of `python3 -c`, because a stem (the question text) usually carries the property it was chosen for and another that was not intended. One way to do it here:

```
python3 -c "t=[45,70,95,120]; print([b-a for a,b in zip(t,t[1:])])"
```

The first differences are 25, 25, 25, which is constant.

**Step two: apply the named error.** A student using the additive test sees constant differences. The distractor's statement is false about this table, so that student picks a different choice.

**Verdict.** The row fails, because its error produced a choice other than its own. Either the choice is wrong for that error or the row's claim is wrong. Claude is told to fix whichever is mistaken and then check the row the error lands on.

Two other outcomes were possible. An error that produces the row's own choice passes. An error that cannot be applied to the stem at all means the distractor is replaced with one the stem can produce.